**A quiet thread gets marked done after a week**

After a week with no activity, a thread in a Claude Code project is marked done automatically. Threads, the per-task sessions Claude coordinates in a project (public beta on Pro, Max, Ultra, Team, and Enterprise plans), can also be marked done by you through the thread's menu, or by Claude when you've completed the final step, for example merging the pull request. In each case the thread moves to the **Resolved** group of the **Threads** tab in the Overview pane. This isn't permanent: open the thread's menu again to reopen it.